A kayak-tour operator's developer is trying out Claude against the small sample `hello-mcp` server on a managed Kubernetes cluster. Listing Services, he spots cluster IPs from a range he does not recognize as private.

For MCP tunnels on Claude Platform (research preview), the Anthropic Helm chart sends traffic to the addresses under `gateway.config.routes`. The sample server needs a single route:

```yaml
gateway:
  config:
    routes:
      echo: http://hello-mcp:9000
```

That target is an in-cluster Service, and some managed Kubernetes distributions allocate the Service CIDR, the address block for Services, outside the standard private ranges. The proxy performs upstream IP validation, so on such a cluster he adds `gateway.config.upstream.allowed_ips` to the same `values.yaml`. This applies with programmatic access and with manual provisioning alike. Once installed, the sample answers at `https://echo.<your-tunnel-domain>/mcp`.